**Multi-step code execution with Programmatic Tool Calling**

Programmatic Tool Calling (PTC) on the Claude API does not limit Claude to one script: Claude can run code in the code execution environment, read its stdout, and write another script based on it. In the Claude Cookbook example dated November 24, 2025, `claude-sonnet-4-6` first identified 3 of 8 engineers who were over the $5,000 standard travel budget. Its second script then called `get_custom_budget`, a mock tool that checks for budget exceptions, for those 3 only:

```python
exceeded_ids = ['ENG001', 'ENG003', 'ENG007']
```